Agents at a meal-kit subscription service suspect that their Claude-based ticket router has started to drift. A "my box never arrived" message seemed to go to one queue last month and to another this month, but all they have is anecdotes.

The measure for this is classification consistency: how consistently Claude classifies similar support tickets over time. It is crucial because routing is only reliable when alike tickets keep landing in the same place.

To measure it, the developer assembles a set of standardized inputs, such as representative tickets about late boxes, skipped weeks and billing questions. That same set is run through the model periodically, and the results are compared from run to run. The benchmark for routing with a large language model is a consistency rate of 95 percent or higher, which gives the agents a number to check their suspicion against.